**Can our own engineers get the same safeguards we give our Claude customers?**

*We resell access to Claude and offer Enterprise Frontier Safeguards to our customers. Our engineers and analysts also use Claude every day, and our security lead wants their prompts covered the same way. Is that possible?*

Yes. What you need is an "internal organization." For a company that offers Enterprise Frontier Safeguards (EFS, currently in beta) to its customers, that term means the separate organization used for your staff's own work with Claude, apart from the one carrying customer traffic. The internal organization can get EFS under the same EFS terms, which puts your engineers' and analysts' prompts under the same safeguards as your customers' prompts.